**How to map a literature task onto the Elicit plugin's tools**

Elicit, a plugin on the Claude marketplace for searching and analyzing scientific papers, provides five tools. This guide lines them up with the three capabilities that its listing describes. The pairing follows the tool names, since the listing gives the names without describing each tool separately.

**Step 1. Add the plugin.** The listing at claude.com/marketplace/plugins/elicit has an "Add to Claude" link, which opens in a new tab.

**Step 2. Find relevant literature.** Elicit accepts natural language queries, so a search can be phrased in everyday wording. Two tools have search in their names:

- `search_papers`
- `search_trials`

**Step 3. Create a report.** A structured report in Elicit extracts data from papers and synthesizes it across them, so the output concerns several papers together. The tool whose name matches this step is `create_report`.

**Step 4. Retrieve the results.** Detailed report results can be retrieved, and the two remaining tools, `list_reports` and `get_report`, have names that point to working with existing reports.

Searching, creating reports and retrieving their results are all done programmatically, in the listing's description. The full set for reference is two search tools (`search_papers`, `search_trials`) and three report tools (`create_report`, `list_reports`, `get_report`).